**Q: When a new model launches, I look at its published scores to decide whether to switch. Isn't that the most objective way?**

Public scores say little about your own work, according to the Claude Academy course AI Fluency for Scientists (beta). Since new models come out often, the course has you build a personal benchmark: a repeatable way to measure whether AI is improving at the tasks you care about.

You build it in the section Set benchmarks for the progress that matters to you, and it consists of five tasks. With it, you can tell in minutes whether a new model is better at your work. That section also has you decide in advance what you will do when one is.